**Reading and answering app reviews with an agent**

An agent can read what users write about an app on Google Play and the App Store and post replies. Crashes and TestFlight feedback are available for it to read too. Tools such as `appstore_reviews`, `appstore_reply_review` and `appstore_delete_review_response` are listed for review work. This is the store feedback feature of the Expo connector, found on the Claude marketplace.